Workspace geo, the Claude Platform setting for where data is stored at rest and where endpoint processing occurs, also applies to Claude Managed Agents, which respects the value configured in the Claude Console. Claude Platform on AWS is a special case: workspace geo cannot be configured there, and Managed Agents sessions on that platform run with workspace geo `"us"`.